# How Claude Code reaches Claude for Government

The Claude Code command-line tool is in early access within Claude for Government. An agency that wants it asks its Anthropic representative for access. Connecting it then involves configuration in two places.

The first place is the **Config** page, where the organization's Claude Code settings are set. The second is the device itself. Every macOS, Windows, or Linux machine that runs the tool needs managed settings, which are administrator-placed settings that direct users to the agency's Claude for Government sign-in.

Timing explains the split. Settings from the organization arrive in Claude Code only once a user has signed in, so anything that must hold from the first launch has to be on the device already. One such item is the sign-in path: the required key `forceLoginMethod`, set to `"gateway"`, removes Claude Code's sign-in choices and shows one **Cloud gateway** screen in their place.

Background traffic is another. The managed `env` block sets four variables to `"1"`:

- `CLAUDE_CODE_DISABLE_NONESSENTIAL_TRAFFIC`
- `DISABLE_TELEMETRY`
- `DISABLE_ERROR_REPORTING`
- `CLAUDE_CODE_DISABLE_OFFICIAL_MARKETPLACE_AUTOINSTALL`

Acting together, these switch off the release-notes download, update checks, automatic setup of the official plugin marketplace, and usage telemetry and error reporting to Anthropic. That holds from the first launch and continues after sign-in.

Where the managed settings are placed decides whether they bind. Claude Code enforces them only from a system file, a macOS configuration profile, or a machine-level Windows policy. A user who enters different values for the same keys in personal settings cannot override them.